Verified K-12 educators in the US can get premium Claude capabilities without paying for them. The free access depends on three things: the person is a K-12 educator, is in the US, and has been verified. Anthropic's name for this offering is Claude for Teachers, and its changelog entry carries the headline "Claude for Teachers is free for verified US K-12 educators."